**Session creation in Claude Managed Agents: resource resolution**

`sessions.create()` starts a session, which is one run of an agent in Claude Managed Agents, Anthropic's hosted agent service. During this call the platform resolves the session's resources, such as a mounted file or a `github_repository` mount. Because resolution happens at this step, a bad mount shows up as a problem at session creation. No tokens have been spent at that point.